**Q: Any concrete example of what Qonto's analyst agent has done for someone?**

One example comes from Allison Pianpanya, Staff Product Marketing Manager for Qonto's AI Lab. The analyst is the Claude-powered agent in the Qonto app that answers questions about past and present transactions. In Anthropic's case study on Qonto, Pianpanya said: "From a single conversation, one of our users was able to rebuild four years of cash flow." She added that the user "identified tax credits, categorized grants, and got a detailed breakdown of his expenses without even opening a spreadsheet."